**Clients that wait after answering a closed tool call in Managed Agents 0.20.0**

A client that answers a tool call and then blocks until the session reports idle can be left waiting on self-hosted Claude Managed Agents 0.20.0. When the call has already closed, an approval, a denial or a result might be followed by no idle event at all. Write the client so that it moves on after answering an already-closed call. The event it shouldn't depend on in that situation is `session.status_idle`.